An on-call database administrator hears that Claude is joining the incident channel and asks what happens at 3am if Claude is slow or wrong about an outage. Would her phone still ring?

It would. In the design of Anthropic's oncall-kit, "Claude is never in the detection path", the chain that notices a problem and raises the alarm. The team's existing deterministic alerting, PagerDuty or an equivalent, stays the source of truth. It fires alerts into the alert channels, and page-worthy alerts page humans directly, exactly as before.

Claude's standing role begins after an alert has fired: it watches the alert channels and triages what lands there, through routine 2 in `templates/routines.md`. The team keeps its alerting tool as it is and adds the watch routine beside it, so her page never waits on Claude's diagnosis.